Enterprise-only security and data controls in Claude consist of four permissions: managing SSO (single sign-on) and authentication, requesting audit logs, managing data retention controls and managing feedback settings. Owners and the Primary Owner hold all four. Users and Admins hold none, and these permissions do not apply to the Team plan.